`scrapy-poet`, `scrapy-zyte-api` and `web-poet` are three dependencies included when a certain Claude Code plugin sets up a new Scrapy project. The plugin's listing on the Claude plugin marketplace states that projects are scaffolded with all necessary dependencies, these three among them. It is Zyte Web Data, which turns plain-English prompts into Scrapy spiders powered by the Zyte API.